A restaurant franchise reviews the menus of 200 locations every quarter. It already has a pricing-check agent and a brand-style agent that do good work, and the developer wants the large parallel job to reuse them.

In Claude Managed Agents (beta), the large job is a workflow run: the server carries out a program, written by the lead agent, that runs many agents in phases. To let that program use agents that were already created, list them inside the `multiagent_20261001` block:

```python
"workflows": {"type": "enabled", "predefined_agents": [...]}
```

The list takes up to 20 entries, in the same entry forms as `subagents.predefined_agents`, the roster that the lead agent delegates to directly. Having the two agents on the roster is not enough, since a run doesn't use it. The workflow can still define extra agents of its own by default. Amazon Bedrock doesn't accept this type.